The CDK-first wait-then-wire flow in the archived riv2025-long-horizon-coding-agent-demo is marked "Status: VERIFIED (2026-02-26)" in the project's CLAUDE.md. According to that file, a live agent run confirmed each step: the agent committed AWS CDK code and stub handlers first, polled SSM deploy-state for deployment status, wrote the full handlers after deployment succeeded, and created `frontend/.env` with `VITE_API_URL`. The configured model listed for that date was `us.anthropic.claude-opus-4-6-v1`.